The scaffold density cap in the science reference of Anthropic's `k12-lesson-differentiation` skill comes with a selection procedure. Because embedded scaffolds are limited to 1–2 per task, Claude is told to pick a primary scaffold first. A second one is added only if it "contributes a genuinely different mode." If the candidate second scaffold covers the same cognitive ground as the primary one, Claude drops it and the task keeps a single embedded support.